The OAuth app used for Linked billing (beta, Claude Platform) pairs two values. One is the redirect URI, the address in the developer's product that receives a customer's browser after the customer approves, and it must follow the redirect URI rules. The other is the client ID, which starts with `clid_`. The client ID is public, and a developer copies it from the **Client ID** shown at the top of the app's page in the Claude Console.